**The `env` key and `APPDATA` on Windows**

The `env` key in a server's entry in `claude_desktop_config.json` can hold the expanded value of `%APPDATA%`. You may need to add it on Windows when a configured Model Context Protocol (MCP) server fails to load in Claude Desktop with an ENOENT error and its logs show an error referring to `${APPDATA}` within a path. Launch Claude Desktop again after the change.

```json
{
  "mcpServers": {
    "filesystem": {
      "command": "npx",
      "args": [
        "-y",
        "@modelcontextprotocol/server-filesystem@2.4.1",
        "C:\\Users\\username\\Desktop",
        "C:\\Users\\username\\Downloads"
      ],
      "env": {
        "APPDATA": "C:\\Users\\username\\AppData\\Roaming"
      }
    }
  }
}
```